**Design note: what controls a merge under Claude Ship**

*Context.* Our organization is on a plan that includes Claude Ship (Team or Enterprise), and we want a person to approve changes to certain paths before they merge on GitHub. PR Steward and Claude Approvals are both in public beta.

*PR Steward is not a merge gate.* This agent pushes commits that fix failing checks and review feedback. By design it neither approves nor merges pull requests. The approvals that we want before anything merges are required through GitHub branch protection.

*Claude Approvals reports, and blocks only under conditions.* It is a check that compares a pull request with a policy file we write and shows who has yet to approve. In the policy we can state how many people have to approve changes to a path, and where Claude may post an approving review. The check stops a merge only where we make it a required check in GitHub. In observe mode, where it reports what the policy would decide, it normally doesn't block.

*Risk: unattended merges.* If GitHub auto-merge or a merge queue is combined with a policy that requires no person's approval, a change can merge without anyone acting.

*Risk: missed issues.* Claude Ship uses AI, and bugs, security vulnerabilities, or other problems may get past it.

*Decision.* Our policy requires a person's approval on the paths we care about, and we make the **Claude Approvals** check required in GitHub when we enforce the policy.